# Preparing to Offer Enterprise Frontier Safeguards on Claude Platform

A company that wants to offer Enterprise Frontier Safeguards (EFS) to its own customers on Claude Platform prepares its organization a single time. The work runs in four numbered steps:

1. Accept the EFS terms.
2. Check that the organization has access.
3. Connect the company's bucket.
4. Create the workspace that has EFS on, where customer traffic runs.

Several settings along the way are permanent, which is why the sequence should be followed as written.

## Who does the work, and where

The person carrying out the setup is an Organization Admin. Every step happens inside the organization that carries the customers' traffic.

## What has to be settled first

Two prerequisites come before step 1. The first is approval: Anthropic has to have approved the company to offer EFS. That approval has a limit, since some approved companies cannot offer EFS for a promptable offering.

The second prerequisite is a chosen path, meaning a decision about who holds the key and the bucket. Steps 3 and 4 depend on the answer. When every customer holds its own key and bucket, the company leaves out both steps: it connects no bucket of its own and skips creating the EFS workspace.

## Scope of this procedure

These four steps describe Claude Platform. A company offering EFS on Amazon Bedrock uses a different procedure written for Bedrock and should not apply this sequence there.